**When the retention rows are missing**

Helen, the Owner of a publishing company's Claude organization, heard from a peer that Claude's idle Slack conversations can be set to expire. She has searched the admin pages twice and found no such option.

The option is Claude Tag's **Retention period for Claude Tag sessions**, which deletes sessions from Slack threads, channels, and direct messages after 30 to 36,500 days without activity. It requires the Enterprise plan. An Owner would find it in two places: the **Retention period for Claude Tag sessions** row in the **Data retention** section of **Organization settings > Data and privacy**, and the **Retention policy** row in **Organization settings > Claude Tag**.

Helen should first confirm that Claude Tag setup is finished. If it is, and she sees neither row as an Owner, her organization doesn't have access to the setting.